# Troubleshooting: an expected event never reached the Inference hooks endpoint

**Symptom.** A Claude Enterprise organization has **Validate tool calls** on, yet its AI security server, the service that returns allow or deny verdicts for Inference hooks, logged no event for something Claude did. Check these expected gaps before debugging the server.

**Was it one of claude.ai's own tools?** A `tool_call` event fires before Claude's tool calls run, but it might omit calls to built-in tools such as those that:

- list, search for or suggest connectors, plugins or skills
- suggest starting research or turning on web search
- search for other tools
- switch to a larger model
- end the chat
- give Claude the user's local time
- read the user's own past chats and saved memory

Look at the next `prompt` event from that conversation. The calls and their results stay in the conversation and appear there, provided another `prompt` event occurs.

**Was the user in voice mode?** Voice prompts and tool calls are sent, but a small share of tool calls isn't, so Inference hooks should not be the only control for voice. Users may not report voice denials clearly either: the call usually ends with a general error message, and the deny reason isn't shown.

**Was it a Claude Security scan (beta)?** Hosted scans of connected repositories are not governed. A session that a user opens to fix a finding is, and so is the Claude Security plugin in Claude Code.

**Was it a smart report?** Anthropic's model calls that build the report aren't sent. What the user typed or uploaded when creating it is governed.